**No assessment, or an assessment before or alongside deployment**

Some processing activities can go ahead under standard safeguards without any privacy impact assessment (PIA). Others need one carried out before or alongside deployment. Anthropic's Privacy Counsel plugin (`privacy-legal`, in the claude-for-legal repository) gives each case its own label when its `use-case-triage` skill classifies an activity: the first case is marked PROCEED, and the second is marked PIA REQUIRED.